`request completed` is the text to search for in the `mcp-proxy` log of a Claude Enterprise MCP tunnel install after a test tool call. Run the search within 2 minutes of the call, using the install's own cluster context, name and directory.

Helm:

```bash
kubectl -n mcp-tunnel logs -l app.kubernetes.io/component=gateway \
  -c mcp-proxy --prefix --tail=-1 --since=2m | grep "request completed"
```

Docker Compose:

```bash
docker compose logs --since 2m mcp-proxy | grep "request completed"
```